**Q: I'm new to this. Which of the Brevo plugin's tools would Claude have for finding out who's in my audience?**

Eight tools in the Brevo plugin for Claude relate to contacts and audience:

- `contacts_get_contacts`
- `contacts_get_contact_info`
- `contacts_get_contact_stats`
- `attributes_get_attributes`
- `lists_get_lists`
- `lists_get_list`
- `contact_import_export_get_contacts_from_list`
- `segments_get_segments`

Three of them begin with `contacts_`, two begin with `lists_`, and the rest cover attributes, the contacts from a list, and segments. All eight have "get" in their names. You don't need to memorize them to ask questions, since the plugin's Claude marketplace listing says you can look up contacts and explore audience segments in plain language within the conversation.